**`YUVRawDataI420` in the Zoom Meeting SDK for Windows**

`YUVRawDataI420` gives access to raw video data in the Zoom Meeting SDK for Windows. The Windows reference in the Zoom plugin, part of Anthropic's knowledge-work-plugins repository, lists seven methods for it.

| Method | Description | Returns |
|---|---|---|
| `GetStreamWidth()` | Video width | `uint32_t` |
| `GetStreamHeight()` | Video height | `uint32_t` |
| `GetYBuffer()` | Y plane buffer | `char*` |
| `GetUBuffer()` | U plane buffer | `char*` |
| `GetVBuffer()` | V plane buffer | `char*` |
| `GetBufferLen()` | Total buffer length | `uint32_t` |
| `GetRotation()` | Rotation angle | `int` |